Savings of 32%, 37%, and 21% per run normally suggest a drop in quality, yet on Anthropic's internal defect-search benchmark they came with higher scores. In the same order, for `low`, `medium`, and `high` effort, mean F1 rose by 3.6, 3.8, and 6.1 points. At `high`, for example, the bill fell from $716 USD to $563 USD. The runs used Claude Managed Agents with a single model and no subagents, and the only change was moving from Claude Fable 5.1 to a pre-release Claude Fable 5.2.